Testing a transport change in the `anthropic` Ruby gem, a developer expects text to trickle in as it is generated, but the stream stays silent and then delivers everything at once. CLAUDE.md in `anthropics/anthropic-sdk-ruby` names the cause among its transport slips. Streaming requests send this header:

```
accept-encoding: identity
```

Without it, every event arrives in one burst at the end. Her change had dropped the header, so she restores it on the streaming path.

Her next task is to stop reading a response partway through. The gem ships its own Net::HTTP transport, and the guidance has a rule for this as well: leaving `Net::HTTP#read_body` early takes `throw`/`catch`, not `break`. She wraps the read in a `catch` and exits it with a matching `throw`.